`recordings_list` is the Zoom MCP tool that lists a user's cloud recordings, with the verified scope `cloud_recording:read:list_user_recordings`. The Zoom plugin's tool reference marks `userId` as required and notes that user OAuth commonly accepts `me`. The optional parameters are:

- `from`, `to`: start and end dates
- `meeting_id` (integer): filter by meeting number
- `trash` (boolean): include trashed recordings
- `trash_type`: trash filter category
- `mc`: additional recording filter flag
- `page_size`: default `30`, max `300`
- `next_page_token`: pagination token